# How to diagnose a Claude Code session that won't start under server-managed settings

Server-managed settings are the Claude Code policy that Claude for Teams and Claude for Enterprise organizations deliver centrally. Work through these checks when a developer can't open a session.

**1. Find out where the client gets its settings.** Normally, Claude Code fetches them from Anthropic's servers at startup and checks for updates every hour during active sessions. A client signed in through a Claude apps gateway fetches from the gateway and waits for the result before the session starts, so the background fetch behavior described below doesn't apply to it.

**2. Read the startup message.** Text containing `before a session can start` or `Your Claude session has expired` means Anthropic requires your organization's settings first. This is usual for a Team or Enterprise claude.ai login saved by the CLI or the VS Code extension, and it takes precedence over normal launch behavior.

**3. Renew an expired sign-in.**

```bash
claude auth login
```

**4. Test the network.** The block also occurs when Claude Code has neither the settings nor a recent cached copy. Verify that the machine can reach `api.anthropic.com`.

**5. Consider an expired cache.** When the startup fetch fails after cached settings have expired, a developer on a saved Team or Enterprise login usually can't start. Any session that does start can run without server-managed settings and warns that no remote policy applies. If your policy sets `forceRemoteSettingsRefresh`, Claude Code exits instead.

**6. Check the provider.** If the session's provider is absent from the cached `allowedProviders` list, Claude Code can wait for the fresh fetch and check again before it refuses. A failed fetch means the session is refused.